**Q: How do I tell Claude Cowork where my material is and where the output should go? I keep looking for two separate settings.**

One control covers both. Select **Work in a folder** in the chat bar to pick the working location, which is the place Claude Cowork reads context from and also the place it saves finished work back to. You have two kinds of location to choose from. The first is a folder on your computer, which is available in the Claude desktop app. The second is a Project, created from **Projects** in the sidebar, which keeps its own files, instructions, and memory across sessions.